**I set `otlp_endpoint` in our Office agents manifest and figured that was final, yet traces are going to the URL our bootstrap service returns. Doesn't the manifest take priority?**

The manifest actually has the lowest priority. In a direct provider deployment of Office agents (Amazon Bedrock, Google Vertex AI, or a gateway), three channels can supply the custom OpenTelemetry collector keys `otlp_endpoint` and `otlp_headers`. When more than one supplies a value, later channels override earlier ones, in this order:

1. Manifest URL parameters are read first.
2. Azure Entra ID claims (`extn.otlp_endpoint` and `extn.otlp_headers`) come next.
3. The bootstrap response, from the JSON endpoint your organization hosts and the add-in calls at startup, is read last.

The bootstrap response wins, which explains where your traces went. An Entra claim would also override your manifest value.